Campsite hunters use a small service that has `claude-sonnet-5-6` open a fresh tab for each park. Its author answers every request for another tab by listing the open pages, assuming the extra entry speaks for itself.

The browser use tool (`browser_toolset_20260801`) on the Claude API asks for more. A successful `new_tab` result is a single `browser_state` block, the application's report on its tabs. That block must also hold exactly one `tab_opened` item in `state_changes`, and its `tab_id` has to match the tab flagged `active: true`.

```json
{
  "type": "tool_result",
  "tool_use_id": "toolu_01WvHSbQVV9j5nWGvTmk4vNL",
  "toolset_name": "browser",
  "content": [{
    "type": "browser_state",
    "tabs": [
      { "tab_id": "tab-1", "title": "Documentation", "url": "https://example.com/docs" },
      { "tab_id": "tab-3", "title": "", "url": "about:blank", "active": true }
    ],
    "state_changes": [{ "type": "tab_opened", "tab_id": "tab-3" }]
  }]
}
```

Here `tab-3` appears twice on purpose: once as the active tab and once as the opening event.